To deliver a user's message to an existing session from PHP and have it appear in your own OpenTelemetry trace, activate a span and send a `user.message` event inside it. The Anthropic PHP SDK method for this is `send` on `$client->beta->sessions->events`, part of the client's `beta` namespace.

```php
use OpenTelemetry\API\Globals;

$tracer = Globals::tracerProvider()->getTracer('my-service');
$span = $tracer->spanBuilder('summarize_issues')->startSpan();
$scope = $span->activate();

try {
    $client->beta->sessions->events->send(
        $session->id,
        events: [
            [
                'type' => 'user.message',
                'content' => [['type' => 'text', 'text' => 'Summarize the open issues']],
            ],
        ],
    );
} finally {
    $scope->detach();
    $span->end();
}
```